**Worked example: upgrading the Zoom Probe SDK**

Suppose a team has a pre-join screen built on the Zoom Probe SDK and plans to move to a newer SDK version. The screen runs `startToDiagnose(jsUrl, wasmUrl, config, statsListener)`, streams the live stats, and waits for the final report payload. The probe-sdk skill in the Zoom plugin, a partner-built Claude plugin in the anthropics/knowledge-work-plugins GitHub repository, has three pieces of advice that bear on this upgrade.

**First, check how the report is read.** The final report typically includes the network diagnostic result, basic info entries and supported feature entries. The names of those fields may differ between versions:

| Content | One name | Other name |
|---|---|---|
| Basic info entries | `basicInfo` | `basicInfoEntries` |
| Supported feature entries | `supportedFeatures` | `featureEntries` |

The skill recommends version-aware adapters, so the team reads the report through code that accounts for the SDK version in use.

**Second, recalibrate.** The team's readiness policy holds the thresholds that sort results into `allow`, `warn` and `block`. The skill advises recalibrating those thresholds whenever the Probe SDK is upgraded, so this upgrade triggers a recalibration. A change in the browser support baseline would trigger one as well.

**Third, keep the record.** The team logs the policy version alongside every final report. If a user later asks why the screen blocked them, support staff have the report and the policy version, which is what the skill says lets them reproduce the decision.